**Which npm package calls Claude on `bedrock-runtime`?**

TypeScript code can call Claude on Amazon Bedrock's `bedrock-runtime` endpoint using keys already held in `AWS_ACCESS_KEY_ID` and `AWS_SECRET_ACCESS_KEY` or in `~/.aws/credentials`, and it can pass `awsSessionToken` when credentials are temporary. If the target is Claude Opus 4.6 or another model numbered 4.6 or lower, pin major version 0, because the latest SDK defaults to API version `2026-10-21` and can get a 400 error. The package is `@anthropic-ai/bedrock-sdk`, and the class is `AnthropicBedrock`.

```typescript
import AnthropicBedrock from "@anthropic-ai/bedrock-sdk";

const client = new AnthropicBedrock({ awsRegion: "us-west-2" });

const message = await client.messages.create({
  model: "global.anthropic.claude-opus-4-6-v1",
  max_tokens: 256,
  messages: [{ role: "user", content: "List two uses for baking soda." }]
});
console.log(message);
```